Two bug reports land on the desk of a developer at an HVAC contractor, both about the load-calculation instructions in its Claude-based estimating app. In the first, the instructions point to a climate table that exists only on the author's laptop. In the second, Claude produced an estimate without performing the required double-check.

The instructions are an Agent Skill, and the reports map to two different evaluation checks. Isolation behavior asks whether the Skill works correctly on its own, and referencing files that don't exist in the Skill's directory fails it. Instruction following asks whether Claude follows the Skill's instructions accurately, and skipping validation steps fails it, as would using the wrong libraries. Both are approval gates that should be in place before any Skill is deployed, so the developer records them as separate failures.